**Finding the server's Deployment name on Kubernetes**

Commands that read the migration Job's log or status need the name of the server's Deployment. For self-hosted Claude Managed Agents, a label lookup in the `cma-server` namespace supplies that name and stores it in the shell variable `$server`. An empty result is the cue to confirm which cluster `kubectl` is targeting.

```bash
server=$(kubectl -n cma-server get deployment -l anthropic.com/role=server -o jsonpath='{.items[*].metadata.name}')
echo "$server"
```